An application asked the Claude API to summarize earlier messages and received a 200 with empty `content`. What next? Reading `stop_reason` suggests the adjustment for a retry: give the call more room, or include fewer messages in it. Retrying is optional, because the conversation can also proceed unsummarized. These are the ways to respond when an on-demand compaction request (`"compaction": {"type": "summarize"}`, beta `compact-2026-09-04`) yields no signed `compaction` block.